**Coming from raw HTTP calls, I'm used to attaching every beta header by hand. How much of that habit carries over to Terraform?**

Only part of it. In the Anthropic Terraform provider, each resource type with `beta_` in its name, such as `anthropic_beta_vault` or `anthropic_beta_deployment`, calls a beta API. When every call to that API needs a particular beta header, the provider sends it, and you write nothing.

What remains your job is any additional header, for example one that just a single argument depends on. List that header in the resource type's `betas` argument. That argument isn't guaranteed to exist on every type, so look at the type's reference page on the Terraform Registry to see whether it has one.